"For discussion" and "worth modelling" are the labels attached to three planning topics in a client review prep document built by Anthropic's `/pre-meeting` skill. The first label follows portfolio drift measured against the reference, as the portfolio platform reports it, and unrealized-loss positions returned by the portfolio platform or custodian. The second follows whatever the data shows about a possible conversion, for example a change in income recorded in the CRM. These are the rebalance, tax-loss harvesting and Roth conversion entries of the Claude for Financial Advisors pre-meeting template.